**Q: HTTP endpoints for listing and killing MCP Inspector sessions? Auth needed?**

The MCP Inspector web backend has two routes behind the Active Sessions list and its terminate action:

```
GET /api/mcp/sessions
DELETE /api/mcp/sessions/<id>
```

The first lists the sessions the backend holds, and the second terminates the session with that ID. Both require the session token, like every other `/api` route. That token is a per-launch value that guards the Node server because it can spawn processes on your machine, and the launcher prints a URL containing it. For scripted launches, set the `MCP_INSPECTOR_API_TOKEN` environment variable to pin a known token.